**Decision guide: responding to four failures in a Zoom meeting service**

"Distributed Meeting Creation and Event Processing with Fallbacks", a reference in the Zoom plugin (partner-built/zoom-plugin in the GitHub repository anthropics/knowledge-work-plugins), describes an architecture for high-volume meeting creation. Its fallback matrix pairs each failure with a primary response, which is tried first, and a fallback. Four of its rows are set out below as questions.

*Did the access token fail to refresh?* Retry the token exchange. The fallback has three parts: fail fast, raise an alert, and pause new meeting-create requests.

*Did the Zoom REST API answer with `429` or a `5xx` status?* Retry with backoff, meaning a wait between attempts, which the architecture makes exponential with jitter. The fallback is to queue the command for delayed retry.

*Did an incoming webhook fail verification?* Reject the request with `401`. The fallback is to alert the security pipeline. Unlike the two rows above, this row lists no retry.

*Is a dependency in outage?* Open the circuit breaker, a guard that stops calls to the dependency for a cool-down period after repeated failures. The fallback is to serve a degraded status and queue commands.

The rows differ in what happens to new work. After REST `429` or `5xx` errors and during a dependency outage, commands are queued for later. After a token refresh failure, the fallback pauses new create requests instead. After a verification failure, the webhook request is refused and the security pipeline is alerted.